An enterprise seller has a discovery meeting tomorrow. She needs to know whether the prospect resembles her best customers, and she wants things to say that go beyond advice such as "ask about their priorities."

The Common Room plugin in Anthropic's knowledge-work-plugins repository handles both needs through company context: what the user's company sells, its ideal customer profile (ICP) and its competitive positioning. Its my-company-context.md reference names a use for each task. In account research, at the reasoning step, findings are positioned relative to the user's ICP, in the form "This account fits your ICP because..." In call prep, the talking points are framed around the value of the user's product rather than generic advice.